**Q: When legal-builder-hub disables a skill, it wipes the skill's config and templates, right?**

No, those stay. The `/disable` command in the legal-builder-hub plugin, part of Anthropic's claude-for-legal repository, works by renaming a file. The community skill's `SKILL.md` becomes `SKILL.md.disabled`:

```
SKILL.md  ->  SKILL.md.disabled
```

With the file under that name, Claude no longer discovers the skill as an active skill. The skill's files, references, templates and config all remain in place. Disabling therefore changes whether Claude picks the skill up, and it does so without removing the skill's files.